`~/.claude/stats-cache.json` holds the aggregated token and cost counts that Claude Code shows when you run `/usage`. A second file, `~/.claude/cache/changelog.md`, is the cached copy of the Claude Code changelog that `/release-notes` displays, and it is refreshed in the background. The retention sweep governed by `cleanupPeriodDays` removes neither file; Claude Code keeps both until you delete them.